How many signed tokens does the server behind a grant-application editor need? Its engineer budgeted for one, left the audience field empty while setting up the account that calls Claude, and now wants to know whether the plan holds.

With Linked billing (beta on the Claude API), where customers pay through their own Claude organization, it usually doesn't. The OAuth app's **Client authentication** tab shows an **Expected audience**, and the client assertions sent to `auth.claude.com` must carry exactly that value in their `aud` claim. Separately, the operator service account, the non-human account that bills linked customers, has a federation rule with its own audience. Left blank, the rule's audience usually differs from the **Expected audience**.

In that case the back end needs two JWTs from its identity provider: one as the client assertion for `auth.claude.com`, and one for the federation rule, to call the Claude API as the service account.